**Delegation over growth in MCP's technical leadership**

Delegation, not expansion, is how the technical leadership of the Model Context Protocol (MCP) project handles its work: it hands matters to Maintainers, working group leads (WG Leads) and interest group facilitators (IG Facilitators) and stays small. Composition matters when a candidate is assessed. The existing members ask whether their group mirrors how broadly MCP is adopted, with enterprises running MCP in production among the adopters considered. The body that works this way is the Core Maintainer group.